**FAQ: mode, effort and image shortcuts in the Claude Code chat input**

All of these actions belong to Claude Code's `Chat` keybinding context, which is the main chat input area. The keys listed are defaults.

**Can I change the effort level without opening a menu?**
Yes, one step at a time. `chat:increaseEffort` moves to the next higher level and `chat:decreaseEffort` moves to the next lower one. Both apply to the current session.

| Direction | Keys |
| :- | :- |
| Higher | Shift+Up, Ctrl+X =, Ctrl+X Ctrl+= |
| Lower | Shift+Down, Ctrl+X -, Ctrl+X Ctrl+-, Ctrl+X Ctrl+_ |

**How do I switch permission modes?**
Shift+Tab triggers `chat:cycleMode`, which cycles through them.

**What do the Meta shortcuts do?**
Meta+P opens the model picker (`chat:modelPicker`). Meta+O toggles fast mode (`chat:fastMode`), and Meta+T toggles extended thinking (`chat:thinkingToggle`). Meta+W runs `chat:workflowKeywordToggle`.

**What is `chat:workflowKeywordToggle` for?**
It dismisses or restores the `ultracode` keyword in the prompt you are currently writing.

**How do I paste a screenshot into my message?**
Copy the image to the clipboard and trigger `chat:imagePaste`. The key is Ctrl+V, with Alt+V as the key on Windows and WSL.

**Which paste key should I use on WSL?**
Either one. WSL has both Ctrl+V and Alt+V bound to `chat:imagePaste` by default.